**Is there anything in the Claude marketplace for running Facebook or Instagram ads?**

Yes. Meta Ads by Markifact is a plugin in the Claude marketplace for creating, managing and reporting on Meta Ads from within Claude. "Meta Ads" here means ads that run on Facebook and Instagram, so one plugin covers both platforms. The developer is Markifact, and the listing files the plugin under two categories, Marketing and APIs. Those two category names are where to look when browsing. Its stated scope has three parts: setting up new advertising, adjusting advertising that already exists, and pulling reports on it.